An advisor preparing for a family's annual review remembers roughly what their private credit fund was worth last spring, and she knows the manager well. She wonders whether an assistant could fill gaps in the meeting document from memory or from last year's write-up.

The `/alts-brief` skill rules that out. It belongs to Claude for Financial Advisors, Anthropic's plugin for Claude Cowork, and it prepares a brief on a client's alternative investments. It tells Claude that every commitment, NAV (net asset value), capital call, distribution, fund name and metric must come from one of three places: a read of an alts platform (iCapital, Addepar or CAIS), a fund document, or the advisor. A guess, a prior brief and knowledge of the manager are all excluded. The advisor may supply a figure herself, but Claude may not carry last year's number forward.